**Matching results to calls that arrive unsorted**

Parallel tool calls from Claude's code did not come in employee order in a Claude Cookbook example of programmatic tool calling (PTC) on the Claude API, published November 24, 2025. With `claude-sonnet-4-6`, the eight `get_expenses` requests from the code execution environment began with ENG007 and continued ENG005, ENG008, ENG006, ENG003, ENG004, ENG002 and ENG001. The example's Python loop collects one result per call and returns the whole set in one user message. Each result is linked to its call by an ID taken from the `tool_use` block:

```python
tool_use_id = block.id
```

That value goes into the `tool_use_id` field of the matching `tool_result`.